After a quick check on fraction addition, a math interventionist has five students whose wrong answers point to earlier content that is not yet secure, and she needs to know exactly which content. The `k12-check-for-understanding` skill in Anthropic's k12-teacher-skills repository calls this a prerequisite gap, meaning prior-grade content not yet secure.

Its math reference file tells Claude to fill the `Prerequisite standards` row of the meta block, the labeled rows describing the check, with the 1–3 most relevant backward-progression standards. Each one appears as a code plus a short gist. These must be the same codes to which the teacher guide routes prerequisite-gap responses, and the guide has to name a prior standard code, never "review earlier work." The interventionist can match a code in the guide to its gist in that row.